The operations dashboard for a customer support bot needs to chart how often the bot opens a help-center page while answering. The developer currently scans each response's content blocks and tallies them by hand.

When the bot uses the web fetch tool, which retrieves webpages and PDFs for Claude, the Messages API already reports this count. The response's `usage` object includes `server_tool_use.web_fetch_requests`, next to token counts such as `input_tokens` and `output_tokens`:

```json
{
  "usage": {
    "input_tokens": 25039,
    "output_tokens": 931,
    "cache_read_input_tokens": 0,
    "cache_creation_input_tokens": 0,
    "server_tool_use": {
      "web_fetch_requests": 1
    }
  }
}
```

This response made one fetch and used 25,039 input tokens. The dashboard can log both values per request. Web fetch has no additional charge on the Claude API beyond standard token costs, so the fetch count measures activity while the token fields track what is billed.